The Sonos plugin for Claude can set volume and mute at two levels: on a single speaker or on a group. Its Claude marketplace listing names four volume tools, which divide the same way. Two of them refer to an individual player, `adjust_player_volume` and `get_player_volume`. The other two refer to a group, `adjust_group_volume` and `get_group_volume`.